# Worked Example: From a Codebase Map to a Learning Prompt

A developer is learning a codebase with a playground, an interactive single-file HTML explorer, that Claude built from the concept-map template of the playground skill in Anthropic's Playground plugin (repository anthropics/claude-plugins-official).

**Opening the map.** For a codebase or domain, the template has Claude pre-populate real data: 15-20 key concept nodes with real file paths and short descriptions, and 20-30 pre-drawn edges based on the actual architecture. Every node starts at the knowledge level "Fuzzy", and the developer adjusts from there.

**Marking knowledge.** Each node in the sidebar list has a click-to-cycle button that moves through Know → Fuzzy → Unknown. The developer sets familiar modules to Know and unfamiliar ones to Unknown.

**Drawing a relationship.** Before drawing, the developer chooses a connection type in a selector; examples are calls, depends on, contains and reads from. With "depends on" selected, clicking one node and then another draws an arrow of that type between them.

**Copying the prompt.** The output is a targeted learning request shaped by those markings, in this form:

> "I'm learning [CODEBASE/DOMAIN]. I already understand: [know nodes]. I'm fuzzy on: [fuzzy nodes]. I have no idea about: [unknown nodes]. Here are the relationships I want to understand: [edge list in natural language]. Please explain the fuzzy and unknown concepts, focusing on these relationships. Build on what I already know. Use concrete code references."

Two rules in the template limit what goes in. Only edges that the user drew are included, and the explanation request mentions only concepts marked fuzzy or unknown.